A physics teacher has a handout on pendulums with a still drawing and three paragraphs of text. She suspects her students would understand more if they could see the thing move.

Anthropic product designer Nate Parrott encourages that instinct. In his July 24, 2026 article on Claude Design, Anthropic's beta tool for visual work with Claude, he cites Bret Victor's talk "Stop Drawing Dead Fish," whose blurb says, "Everything we draw should be alive by default." Parrott urges designers, in Claude Design or any other tool, to think about how to make their creations alive. His favorite Claude Design creations don't fit existing boxes: docs with interactive simulations, slide decks that talk to you, diagrams that are also videos, and designs that are also their own editors. The teacher's idea matches the first kind, a doc with an interactive simulation.